**Q: Our MCP SDK fails a merged conformance test that we think contradicts the spec. We filed an issue, so it stops counting against our tier now, correct?**

Not yet. Under SEP-2484, the MCP proposal created 2026-03-27, opening an issue in the conformance repository is the right first step, and the issue should cite the specific spec text the test contradicts. The test is only considered disputed once a conformance maintainer applies the `disputed` label, so filing alone doesn't give it that status. After the label is on, the test does not affect SEP-1730 (SDK Tiering) assessments and does not count toward tier percentages until the dispute is resolved.